# FAQ: settings admins look for in Claude Tag and won't find

Claude Tag is the Claude app that responds in Slack channels and direct messages (DMs).

**Can we run it through a third-party deployment?**
No. Claude Tag runs on Anthropic's first-party service and isn't offered through third-party deployments.

**Can we give the app our own name or logo in Slack?**
No. Its name, @-handle, and avatar are fixed, and no per-workspace rename setting exists.

**Can we cap how much one person spends in channels?**
No. Spend limits are set for the organization and for channels, not for individual members' channel work. One-to-one DMs follow a different rule: when the member has connected a Claude account, that usage bills to their own seat under the seat's usual limits.

**Can we turn Claude off in group DMs only?**
No. Stopping Claude from answering in group DMs also means stopping it in one-to-one DMs or in the workspace's channels. A single group DM has no settings of its own either, so you can't turn Claude off in one or attach an access bundle (a set of credentials and other access) to one.

**Can we list the only people allowed to use Claude in one channel?**
No. The restriction toggle, found under **Access** on the **Advanced** tab of **Claude's access > Channels > Slack**, governs who can invoke Claude across the workspace. It is named **Restrict to roles with Claude Tag access** on Enterprise and **Restrict to your organization** on Team, an Owner must change it, and it has no per-channel list.